**Q: My scheduled Sentry triage agent on Claude Managed Agents worked fine, and today's run died with `mcp_authentication_failed_error`. What would cause that?**

One cause the Sentry triage quickstart in anthropics/claude-quickstarts documents is that the refresh exchange has stopped succeeding. Normally Anthropic trades the refresh token in the vault credential for a new access token when the old one expires. That exchange can stop working when the grant was revoked in Sentry, when the upstream Sentry session behind it lapsed, or when the refresh token was rejected.

In those cases the next run fails with `mcp_authentication_failed_error`, and the credential needs re-authentication. The event `vault_credential.refresh_failed` is also emitted to any webhook you have registered, so a registered webhook gives you a second signal.